**My laptop exports `ANTHROPIC_API_KEY` for everything. Tomorrow I add an OpenTelemetry destination on Claude Models on Google Cloud (Anthropic managed). Anything to clean up?**

Yes. That platform authenticates with your Google Cloud credentials, whether you use the SDK, the `ant` CLI or plain HTTP. With the CLI, clear the CLI credentials first, including `ANTHROPIC_API_KEY` and any `--profile` option, and don't sign in with `ant auth login`.

If you manage the destination (the OTLP endpoint and authentication that the API uses to deliver spans) over HTTP, for example with cURL, use the base URL for organization-level routes. You can recognize it by its ending: `/claudeOrganization/invoke`.